**`CLAUDE_CODE_SKIP_FAST_MODE_ORG_CHECK`**

`CLAUDE_CODE_SKIP_FAST_MODE_ORG_CHECK` set to `1` skips Claude Code's client-side fast mode availability check. It exists for proxies that intercept the check's request rather than refuse it. A separate variable, `CLAUDE_CODE_SKIP_FAST_MODE_NETWORK_ERRORS`, addresses networks that block the request, and it works by treating a failed check as available.

```bash
export CLAUDE_CODE_SKIP_FAST_MODE_ORG_CHECK="1"
claude
```